**What does a tool approval handler look like in Python?**

*First time handling confirmations in a Claude Managed Agents (beta) session. Sample code, please?*

With the Python SDK, run this inside your stream loop for each tool-use event. `confirmed` is a set holding the IDs you've already confirmed in this session:

```python
if event.evaluated_permission == "ask" and event.id not in confirmed:
    confirmation = {
        "type": "user.tool_confirmation",
        "tool_use_id": event.id,
        "result": "allow" if approve(event) else "deny",
    }
    client.beta.sessions.events.send(session.id, events=[confirmation])
    confirmed.add(event.id)
```

The condition picks out calls whose `evaluated_permission` is `"ask"` and skips any you've answered before. `approve()` is a function you write: have it ask a person or apply your own rule, and make it deny when nobody is attending. Subagent calls cross-posted to the primary thread go through the same code, since the server routes by `tool_use_id`.